An owner deciding between prompt A and prompt B for a Claude-based duplicate-ticket detector needs to see what each prompt gives up. Prompt B might flag fewer tickets wrongly while letting more real duplicates slip through, which means higher precision and lower recall. Its overall accuracy could still come out ahead and conceal the exchange, and a moved false-positive rate can be concealed the same way. Only the owner can say which side matters more, so the eval report gives every confusion-matrix metric its own column.